An agency handling several brands and client ad accounts can manage them from a single place with Adspirer Social Ads. Moving from one account to another happens in conversation. The Claude marketplace listing says users can "run PPC and paid media reporting across your whole book," and it names both agencies and in-house teams as the users the Meta and TikTok advertising agent is built for.